Claude Opus 5.6 costs $4 per million input tokens and $20 per million output tokens, and Claude Managed Agents adds $0.08 USD per session-hour of runtime. For a 1-hour coding session with 50,000 input tokens and 15,000 output tokens, input comes to 50,000 × $4 / 1,000,000 = $0.20 and output to 15,000 × $20 / 1,000,000 = $0.30. Adding $0.08 for runtime gives $0.58 USD. The example assumes no cached tokens and Anthropic's rates, which don't apply on Amazon Bedrock.